A running club's treasurer views membership payments in a table inside the chat and asks for a button that saves them as a spreadsheet file. The club's developer tries an ordinary download link, and no file arrives.

In an MCP app widget, the iframe sandbox blocks a direct `<a download>`. The messaging reference in Anthropic's `build-mcp-app` skill gives `app.downloadFile({ name, mimeType, content })` from `@modelcontextprotocol/ext-apps` instead, which performs the download through the host. The `content` value must be a base64 string, so the CSV text is encoded before it is passed:

```js
const csv = rows.map((r) => Object.values(r).join(",")).join("\n");
app.downloadFile({
  name: "export.csv",
  mimeType: "text/csv",
  content: btoa(unescape(encodeURIComponent(csv))),
});
```

The developer attaches this code to the export button, where `rows` is the table's data, `name` is the file name and `mimeType` is `"text/csv"`.